A coding agent for a website builder runs on the Claude API, and its owner has tested several speed changes one by one against the current setup. His spreadsheet says only "good" beside the winners, including a limit that ends long-running tasks and a change that raised the bill.

A measured latency search, which weighs changes on the project's eval, labels these more precisely. A change is **kept** when it did its job on this workload. For most changes, that means a shorter wait on the chosen metric. A limit is judged differently: quality must have held, and the record shows how many tasks it ended and the new worst case.

He should also note whether each kept change costs quality or money. One that does is a **trade**. The mark matters later, because trades are added one at a time to the set of kept changes that aren't trades.